**Is there a command that reviews a whole project's Claude API spending, and what do I get at the end?**

Yes, the claude-api skill has one:

```
/claude-api cost-optimize
```

It runs a holistic cost pass over the project's Claude API usage, looking at request shape, caching, loop structure, output, batching, effort and model. The opening step establishes three things: the scope (which code is covered), the quality bar (the eval, tests or outcome checks for the LLM calls) and the baseline cost per task. It's interactive by design, so expect questions when context is missing or a step would spend real money. The workflow finishes with two deliverables, the cost profile and the changes.